An academic advisor at a community college is thinking of mentioning a weekly planner to students who already chat with Claude. Before she does, she wants to know exactly which actions it exposes, rather than relying on a one-line description.

Goony's page in the Claude marketplace answers this with a list of tools, the named operations that the plugin provides. Goony is a weekly planner, and it has 14 of them:

```
add_fixed_events
add_tasks
complete
explain_block
find_items
get_changes
get_context
get_plan
list_tasks
manage_categories
move_block
pin_block
update_settings
update_task
```

Two of the names, `add_tasks` and `add_fixed_events`, echo the listing's statement that Goony adds a user's tasks and fixed events. Her students would not need to memorize the list, since the listing describes telling Claude about the week the way they would text a friend.